# Worked example: asking for memory in "Ship Your First Managed Agent"

Suppose a participant in the "Ship Your First Managed Agent" workshop (anthropics/cwc-workshops), which teaches Claude Managed Agents, has finished Parts 1 and 2 and types "make it remember". The workshop's CLAUDE.md prescribes the following response from Claude Code.

The request is read by intent. "Make it remember" and "give it memory" both mean Part 3, just as "start" or "get the agent online" means Part 1, "add multiagent" or "give it a team of investigators" means Part 2, and "add the report" or "let it write a postmortem PDF" means Part 4. Typing "next" would have selected Part 3 too, since it picks the lowest-numbered part still left as a stub.

Claude Code reads the Part 3 stub comments in `agent.py` for exact call shapes and values that cannot be looked up (model constants, mount paths, the beta header). It implements those functions and the small addition named for an earlier function, the memory resources in `start_session()`. Any cloud resource is created through `state.sync(...)`, with `state.name(...)` in `name=` and `state.owner()` in `metadata=`, which keeps people's resources apart when a room shares one API key.

Unprompted, it runs the check against the live API and fixes failures until the part prints PASS:

```
python check.py --part 3
```

Three short bullets follow: what changed, the Managed Agents concept involved and where the dashboard shows it. Then Claude Code stops. Part 4 keeps raising `NotImplementedError`, which the dashboard uses to show which parts are on.

Had Part 2 still been a stub, Claude Code would have done it first and said so. Only an explicit request like "build everything" lifts the one-part limit.